Anthropic's `k12-lesson-differentiation` skill sets an order for writing a lesson's Design canvas. Claude writes the canvas's settings first. They consist of the full list of artboards in order (an artboard is one printed page), the canvas pages, one per document and named for it, and which canvas page it opens on. The artboards come afterwards, written in one batch per document, each on its document's canvas page.